**New here. Where do I see why Anthropic rejected my bucket when I saved the workspace?**

The Claude Console opens a dialog listing the checks that failed for your Enterprise Frontier Safeguards (beta) customer-owned bucket. For any failed check other than one starting "Another organization's External Storage", which is handled differently, correct the cause and save the workspace again. Contact your Anthropic account team when the cause isn't clear.

Sometimes there is no list to read. If you selected a bucket under **Safety Case and Transcript storage**, no checks appear, and the error says nothing about Human Review, treat it as a refusal under that setting. Start by looking at the role names: a bucket whose roles have fixed names, such as `anthropic-efs-ingest`, can't receive Transcripts and Safety Cases.